**The agent definition during a move to `self_hosted`**

An agent definition in Claude Managed Agents (beta) holds the model, prompt, and tools. It is separate from the environment, which only sets where tools and code run. Because of that split, the definition stays as it is when you leave an Anthropic-managed cloud environment for a self-hosted sandbox on your own infrastructure. You keep the agent, create an environment of type `self_hosted`, and reference that environment's ID in new sessions and deployments.